`contradicted_by` is a nullable string column on every entity tab of the consolidated dataset in the claude-for-manufacturing plugin. It is filled only on a mismatch class 6 row, where it names the system and record showing that the missing activity happened, for example `quality_ncrs.csv NCR-2026-0141`. When the column is set, the dataset contract requires the consuming skill to treat the record as an exception, described as "one-sided, contradicted by" the named record. It is never reported as "Checked, nothing wrong".